**Q: What is iGent AI's Maestro, and what did the company say Claude Sonnet 4's longer context changed for it?**

A: Maestro is a software engineering agent from London-based iGent AI, described as an AI partner that transforms conversations into executable code. Sean Ward, iGent AI's CEO and Co-founder, commented on it in Anthropic's August 12, 2025 announcement of the 1M token window. He said that "Claude Sonnet 4 with 1M token context has supercharged autonomous capabilities in Maestro, our software engineering agent at iGent AI." Ward also said the leap "unlocks true production-scale engineering—multi-day sessions on real-world codebases—establishing a new paradigm in agentic software engineering." These assessments are Ward's own.